An automated review flagged a problem that Aiko believes is a false alarm. She resolved the thread on GitHub, but her policy's severity condition didn't change.

In Claude Approvals, a classifier can report findings as review threads, and a condition can read the severity of the open ones as `.severity`. A person can lower `.severity` by resolving a finding only if a rule's `findings` key lists who may close findings. Aiko's `.claude/approvals.yml` has no such key, so an administrator would add one:

```yaml
# on a rule with no if, beside verdict
    findings:
      resolution:
        claude/code_review: [acme/leads, "!pr/authors"]
```

Listed people close a finding by resolving its thread or with `@claude approvals resolve`. Keep these lists short, because listed users can lower `.severity` and pass a failed review by closing findings with nothing fixed.